A procurement team has an agent that fills in supplier order forms on websites. Its developer reuses a generic executor that launches all of Claude's requests at once and carries on past errors. Now and then the submit click lands before the quantity is typed.

The Claude API generally lets an application choose the execution order for parallel tool calls, but the computer use tool and the browser use tool are stricter. When Claude returns several of their member tool calls in one turn, which is called a batch action, the application runs them sequentially in the order they appear and stops at the first failure.

The form-filling agent needs a separate path for these calls: a plain loop that halts on an error. Calls left unrun still get results. Each of the two tools defines the exact text to return for skipped calls, so the developer shouldn't improvise that wording.